`limited` and `unrestricted` are the two modes of `networking`, the field governing outbound network access from a Claude Managed Agents (beta) cloud sandbox. Under `limited`, the sandbox reaches the hosts in `allowed_hosts`, and setting `allow_package_managers` or `allow_mcp_servers` to `true` permits additional access. Under `unrestricted`, outbound access is full apart from a general safety blocklist, and the mode carries risks you should review before enabling it. Prefer `limited` unless the agent has to reach sites you cannot list beforehand.